Anthropic's `fraud-detection` skill (repository anthropics/healthcare) words its findings as "indicators consistent with [scheme]" and does not call them "fraud." The skill describes this as standard language for an SIU (special investigations unit), and its renderers, the scripts that produce the reviewable output, use the same framing. Its reasoning is that a pattern match in claims data doesn't establish intent. Deciding intent is left to a downstream investigative or legal determination.